**A written reason followed by a true or false verdict**

Scoring a retrieval augmented generation (RAG) system end to end calls for a pass or fail on every answer it produces. The Claude Cookbook's RAG guide (July 2, 2024) obtained this by showing a second model both the system's Generated Answer and a reference Correct Answer. Each reply put the reasoning in `<explanation>` and the result in `<is_correct>`, with `<content>` wrapped around both. A failing verdict looked like this:

```xml
<content>
<explanation>The Generated Answer is incorrect because it omits a key region ...</explanation>
<is_correct>false</is_correct>
</content>
```

That grader, known as the LLM judge, was Claude 3.5 Sonnet in the recorded run, and Claude 3 Haiku wrote the answers.